**What to watch when a router changes models**

Failure counts reveal nothing about model changes in Claude API preserved thinking, because as of 2026-09-03 those requests return 200. The thing worth watching is whether the new model used the earlier `thinking` blocks. When Claude Fable 5.1's blocks go to Claude Fable 5, each one is left out and, with the beta header on, reported like this:

```
{"type": "thinking_dropped", "reason": "model_binding_mismatch", "path": ...}
```

Going the other way, the blocks are kept. The deciding factor is the direction of the switch.